**Input sizes vary wildly in my pipeline. Must I work out the exact input length before asking for the longest possible output?**

No. The Claude Messages API has a stop reason, `model_context_window_exceeded`, that lets you request the maximum possible tokens without knowing the exact input size. It means that Claude stopped because it reached the model's context window limit before reaching `max_tokens`. The response is still valid, but it is truncated, so treat it as incomplete output. In Python:

```python
if response.stop_reason == "model_context_window_exceeded":
    print("Response reached model's context window limit")
```

Claude 4.5 and later models can return this value. Earlier models need the `model-context-window-exceeded-2025-08-26` beta header to enable it.